Keeping one set of figures is the reason Claude is told to take the business snapshot numbers as `business-pulse` produces them rather than calculate them a second time. The `business-pulse` skill owns that snapshot, called the pulse, which gives context to a recurring report. The instruction, "Do not recompute the pulse numbers," appears in report-pack, the skill in Anthropic's Small Business plugin that delivers the pack and the pulse to the owner.